**We joined Anthropic's Development Partner Program a while back. If we quit now, the Claude Code sessions we already shared get deleted straight away, right?**

Leaving doesn't work that way. Your organization can leave the Development Partner Program, the optional program for sharing Claude Code sessions with Anthropic, at any time. However, data that was already provided is still retained for up to two years.

So there are two separate points: you're free to end participation whenever you like, but exiting doesn't clear what was shared earlier. For accounts on prepaid billing, there's one more consequence to weigh before leaving, which is that you can't rejoin from the Claude Console afterward.